A pipeline that runs `terraform plan` or `terraform apply` on Claude API resources needs a way to authenticate without a person signing in. For the official Anthropic Terraform provider (`anthropics/anthropic`, currently in beta), the answer is Workload Identity Federation, in which the pipeline presents an identity token and works with an access token. The federation settings belong in a profile, and the pipeline chooses that profile by setting the environment variable `ANTHROPIC_PROFILE`.